On a patchy train connection, a field-survey app in Python loses updates from its Anthropic-hosted agent whenever the link drops. The team also wonders what to do if a deployment platform it is considering can't run such agents.

For Claude Managed Agents (beta), the `claude-api` Agent Skill gives Claude material on both questions. Its client patterns include lossless stream reconnect, which addresses the dropped updates. They also cover the `processed_at` queued/processed gate, interrupt handling, file-mount pitfalls and credential handling. Its language-specific docs, Python included, explain creating persistent agents, starting sessions, streaming events and handling tool confirmations.

The skill also covers which platforms support Managed Agents. On a platform that doesn't, the alternative is the Messages API with tool use. Asking Claude to debug the Managed Agents client in Claude Code, where the skill is bundled, activates it automatically.